`Bounds` is a frozen Python dataclass in the Claude latency optimization cookbook (November 2, 2026) that records what a product fixes before it looks at any result. Its `bar` field is the share of tasks the product needs right, set to 0.95, and `metric` names the wait users feel. `RACE` is the notebook's object holding the test results. Settings under the bar are dropped, the rest are sorted by the metric, the first is picked, and any setting whose difference from it is "not significant" is marked as tied.

```python
@dataclass(frozen=True)
class Bounds:
    """What a product fixes before it looks at any result"""
    bar: float  # the share of tasks it needs right
    metric: str  # the wait its users feel: "p50", "p90", "first token p50", or "first token p90"

    def outside(self, cfg):
        """Why the setting is out, in words. Empty if it meets the bar"""
        return "under the bar" if RACE.value(cfg, "correct") < self.bar else ""
```